For input, the amendment-history skill in the commercial-legal plugin of Anthropic's claude-for-legal repository accepts directly uploaded files, and several can be given in a single invocation. If the user provides none, the skill tells Claude to ask for them. Two other routes appear in the skill file but are labelled "coming soon": supplying a CLM (contract lifecycle management) ID, and supplying a link to a document repository.